After saving a new workspace with the company's bucket, the admin for a coffee roaster's internal inventory assistant notices that a review setting has switched itself off. She wonders whether to turn it back on so that Anthropic's staff keep checking traffic.

The change is expected with Enterprise Frontier Safeguards (EFS), in beta on Claude Models on Google Cloud (Anthropic managed). The Claude Console turns Anthropic Human Review off when a workspace is saved or created with your bucket, and with EFS it is always off. Once the change takes effect, the small, specialized team at Anthropic no longer reviews the workspace's new prompts and responses. Reviewing the Safety Cases that Anthropic sends becomes the roaster's job, so she should name the reviewers before she sends real traffic.